Richpanel, the helpdesk company behind the Richpanel AI listing in the Claude marketplace, states there that more than 3,000 brands run customer support on its platform. The brands it names are Ridge, Jones Road, Shinesty, Lashify, Lomi, Pela, Aeons and Kimberly-Clark. According to the same listing, Richpanel customers together generate over $14 billion in revenue a year.